**Two Founders, Two Angles: What Kai's CTO and CEO Said**

Anthropic's customer case study on Kai quotes two of the company's co-founders. Kai is a cybersecurity company whose autonomous defense platform uses Claude to analyze security findings, routing that work across Claude Sonnet and Opus models. The two founders speak to different parts of the story.

| Speaker | Role at Kai | Topic | Claim |
|---|---|---|---|
| Damiano Bolzoni | Co-founder and CTO | The model | Claude stood out for its consistency. |
| Damiano Bolzoni | Co-founder and CTO | The engineer's workload | Application security (AppSec) findings arrive as commit-ready fixes. |
| Galina Antova | Co-founder and CEO | The pace of progress | Frontier model advances were outrunning Kai's early expectations. |

Bolzoni's remarks concern how the platform performs. On the model, he said: "What stood out about Claude was its consistency. The combination of analysis, depth, and instruction-following held up." On what engineers see, he drew a contrast with being handed a vulnerability report and a problem to solve. "For AppSec findings, they receive commit-ready fixes with the dependency analysis already done," he said, adding: "What remained was the work that actually requires human judgment."

Antova's remark compares the present with the company's beginnings. She said that advances in frontier models were accelerating what is possible more quickly than Kai anticipated when it started building.

The CTO's statements describe the model's observed qualities and the output that engineers get, while the CEO's statement describes the rate at which the underlying models are changing what the company can attempt.